A hobbyist who builds small integrations with the Model Context Protocol (MCP) has been emailing a friend about a limitation he keeps running into. He would rather talk it over with other people who care about the same problem.

The MCP project runs a public Discord server at https://discord.gg/modelcontextprotocol. It has open chats for Interest Groups, the groups that identify and articulate problems MCP should address through open discussion. Joining the server and finding the chat for the relevant group puts his limitation in front of that audience.

Not every channel on the server is necessarily open to him. The MCP project may keep private channels for certain communications, alongside the public chats that anyone can take part in.